# Worked example: keeping a scheduled `claude -p` job signed in

A developer runs a nightly `claude -p` job with text output on a Linux server, using Claude Code v2.1.318 and a claude.ai login. With `CLAUDE_CONFIG_DIR` unset, that login is stored in `~/.claude/.credentials.json` with file mode `0600`. On a Windows machine the equivalent file would be `%USERPROFILE%\.claude\.credentials.json`, which inherits the profile directory's access controls and is limited to the user's account by default.

**November 1.** The developer checks how long the login lasts:

```bash
claude auth status --text
```

```text
Sign-in ends: between 2026-11-20 and 2026-11-23 (2026-11-23T17:04:11.000Z)
```

The line, printed by v2.1.318 or later, gives two dates. November 20, the earlier one, is the deadline for signing in again. Had the job used another kind of credential, or had no date been known, the line would be missing.

**November 2 to 12.** The job runs every night and the dates stay where they were, because using Claude Code doesn't extend a stored login.

**November 15.** The later date, November 23, is now under 10 days away. The run prints `Warning: this sign-in` on stderr. A job that logged only stdout would have missed it, so this one captures stderr too.

**November 16.** Ahead of the earlier date, the developer runs `claude auth login` and signs in again in the browser. Typing `/login` inside Claude Code would have served the same purpose. A status line saying `any day now` or `may have ended` would have called for signing in on the spot.